The safe assumption for any change to content already sent to the Claude API is that it invalidates the `thinking` blocks after it on Claude Sonnet 5.5 and similar models, unless the change is a known ignored case such as key order. Re-encoding an old image so that its bytes differ counts. So do trimming tool-result text, altering a value in `tool_use.input`, and reflowing spaces or line breaks within a text block. This strict default belongs to the preserved-thinking conversation check.